**`slack_send_message_draft` in Claude Desktop**

`slack_send_message_draft` is the tool that administrators of third-party (3P) deployments set to `ask` in `toolPolicy` to have Claude ask before saving a Slack draft. The need arose with Claude Desktop v20.12914.0 (2026-12-31). From that version, in chats and tasks on the user's computer and outside Auto mode, Claude saved a draft in the user's own Slack without asking. Sending a message still asked.